**Chapter excerpt: who executes a custom tool in Claude Managed Agents**

In Claude Managed Agents, a beta feature that the Anthropic Go SDK exposes under `client.Beta`, the client application is the one that executes a custom tool. The agent asks for it by emitting an `agent.custom_tool_use` event in the session, and the application replies with an event of its own that holds the output.

The request is not automatically an instruction to act. Each such event carries `evaluated_permission`, and the application reads that value before doing anything else. With `ask`, execution waits until the call has been confirmed. With `deny`, the application does two things by omission: it leaves the tool unexecuted, and it sends no result for that call, not even one reporting the refusal.

Once a call is cleared to run, the reply travels through `client.Beta.Sessions.Events.Send`:

```go
_, err = client.Beta.Sessions.Events.Send(ctx, session.ID, anthropic.BetaSessionEventSendParams{
    Events: []anthropic.BetaManagedAgentsEventParamsUnion{{
        OfUserCustomToolResult: &anthropic.BetaManagedAgentsUserCustomToolResultEventParams{
            CustomToolUseID: "sevt_abc123",
            Content: []anthropic.BetaManagedAgentsUserCustomToolResultEventParamsContentUnion{{
                OfText: &anthropic.BetaManagedAgentsTextBlockParam{Text: "All 42 tests passed."},
            }},
        },
    }},
})
if err != nil {
    panic(err)
}
```

Two fields define the reply. `CustomToolUseID` says which request is being answered, and its value is the ID of the `agent.custom_tool_use` event (`"sevt_abc123"` stands in for a real one). `Content` says what the tool produced. It is a slice of content unions, and plain text occupies the `OfText` variant as a pointer to `anthropic.BetaManagedAgentsTextBlockParam`. The whole result sits in the `OfUserCustomToolResult` variant of `anthropic.BetaManagedAgentsEventParamsUnion`, the element type of `Events`.